**I'm modeling Claude Tag Bundles in an internal dashboard. Which fields come back, and does the oldest Bundle come first?**

The newest comes first. Listing Bundles (named sets of access for Claude in Slack) with the Claude Tag API returns a paginated list: the Bundles sit in a `data` array, next to a `next_page` field. Each Bundle object carries `type`, whose value is `"bundle"`, plus `id`, `display_name`, `description`, `instructions`, `created_at`, and `updated_at`:

```json
{
  "data": [
    {
      "type": "bundle",
      "id": "capp_011CZkZjLP1cWxj5EtMmdgbq",
      "display_name": "Support tools",
      "description": "Issue tracker and the support runbooks repository.",
      "instructions": "Check the support runbooks before you answer a customer question.",
      "created_at": "2026-09-12T08:15:30Z",
      "updated_at": "2026-09-30T13:02:47Z"
    }
  ],
  "next_page": null
}
```

The API is in beta and available only to Claude Enterprise organizations.